A graduate student on a tight budget owns a domain and wants it to open his CV, which is a Google Doc. Before trying anything, he wants to know whether he has to register somewhere and what he will have to pay.

For the Domain for Anything by WeInc plugin, an account is required: it needs a WeInc account, and he can create one free when Claude asks him to sign in. Forwarding a domain to any link is free, which covers his case, provided the link is an https page and not a shortened link or a download. A different use falls under a separate offering. Putting a WeInc website on one's own domain is part of WeInc's Starter. Since the student only wants to forward his domain to a document, that condition does not apply to him.